None of the examples matched. Sofia, who is making a code-review helper for a game studio on the Claude API, scanned the sample list of hosted tool servers in the Claude Platform documentation and did not see the service her team relies on. She began planning an integration of her own.

That list holds only examples of remote MCP servers, the servers that offer remote access to services and tools through the MCP protocol and that developers reach with the Anthropic MCP connector API. Hundreds more MCP servers can be found on GitHub at https://github.com/modelcontextprotocol/servers, so Sofia searches there before building anything.

If a suitable remote server turns up, she reviews its documentation, ensures she has the necessary authentication credentials, and follows its server-specific connection instructions. She should connect only to a server she trusts, after reviewing its security practices and terms.